**Permission, model, and effort settings in the console's Claude Code JSON**

`permissions.deny` and `permissions.ask` apply from the JSON on the Enterprise Admin Console's **Claude Code** page when each is a list of rules. Claude Code applies `permissions.disableBypassPermissionsMode` and `permissions.disableAutoMode` when the value is `"disable"`, and `permissions.blockReadsOutsideWorkingDirectories` when it's `true`. Outside the `permissions` group, `deniedModels` takes a list of models and `maxEffortLevel` takes an effort level.

```json
{
  "permissions": {
    "ask": ["Bash"],
    "disableBypassPermissionsMode": "disable",
    "disableAutoMode": "disable",
    "blockReadsOutsideWorkingDirectories": true
  }
}
```